Claude Code can take work handed off from Slack. A user tags @Claude in a thread that contains a bug report or a feature request. Claude reads the whole thread, works through the task in stages, and posts the resulting pull request back in the same thread. Everything stays in the channel history, where the rest of the team can see it.